Three tools called `get_design`, `read_files` and `update_design` appear together on one listing in the Claude marketplace. They belong to a plugin whose purpose is to let users discuss and iterate on designs from a frontend design AI agent while working in Claude. That plugin is Magic Patterns, named after the agent whose designs it works with.